Compare the user profiles of two end customers on Claude Platform, one covered by an Anthropic program and one covered by none, and both list the same program names. That uniform set of keys lives in `programs`, which the C# and Go SDKs call `Programs`. Each key stands for a program: `cyber` (`Cyber` in C# and Go) is one example, and `efs` (`Efs` in C# and Go), meaning Enterprise Frontier Safeguards, is a second. What differs between the two profiles is the value under each key.